Priyanka, an IT consultant, is advising a logistics client whose processes pass through many different applications and take several steps to finish. The client asks her how widely a Claude add-on can reach and whether it copes with more than a single action at a time.

She looks at Tray.ai in the Claude marketplace. According to its listing, Tray.ai has 700+ connectors, the links through which it reaches applications, and it supports complex, multi-step workflows. The first figure speaks to reach and the second point to long processes. The listing goes on to say that Tray.ai "can handle virtually any automation your business needs." Priyanka passes that sentence along as the listing's own claim, with the qualifier "virtually" intact, and reports the 700+ count and the multi-step support as what the listing states.